**Q: Zoom's GraphQL API is generally available and covers everything the REST API does, right? I'd like to drop REST entirely.**

No on both counts, according to the GraphQL reference in the Zoom plugin, a partner-built plugin in Anthropic's knowledge-work-plugins repository. It lists the status of the Zoom GraphQL API as beta, and access requires signing up at https://beta.zoom.us/key/GRAPHQL. It also warns that not all Zoom REST endpoints are available in GraphQL yet. Before dropping REST, sign up for the beta and check whether each operation your integration relies on has a GraphQL equivalent. Any operation that is still missing from the beta would have to stay on the Zoom REST API.